`for await (const event of stream)` is the last of three ordered steps that start a Claude Managed Agents session from the TypeScript SDK. The loop consumes the session's events, and it relies on a stream opened before the first `user.message` was sent. Opening comes first, sending second, iterating third:

```ts
const stream = await client.beta.sessions.events.stream(session.id)
await client.beta.sessions.events.send(session.id, {
  events: [{ type: 'user.message', content: [{ type: 'text', text: 'Hello' }] }],
})
for await (const event of stream) { /* ... */ }
```

Sending before the stream is open can lose the agent's first events.